Text that instructs a model and arrives from an MCP server can carry prompt injection. A skill, meaning a directory with a `SKILL.md` of workflow instructions for an agent, is exactly that kind of text, and a server being connected does not make its skills authoritative. For this reason the Skills Extension for the Model Context Protocol (SEP-2640, created 2026-04-23) sets security requirements, including that skill content cannot cause host-side code execution without explicit per-skill user approval.